Effort, set through `output_config.effort` in the Claude API, interacts differently with prompt caching and with thinking blocks. For caching, a new value can invalidate the messages cache, and on some models the tool and system caches are invalidated along with it. For thinking, a new value is safe: on models with preserved thinking, the blocks stay valid. Writing the default effort value into the request explicitly is equivalent to leaving the field out.